**My `~/.claude` is a git repo, so I expected Claude Code to version my plugins by its commits. Why does one show `unknown`?**

Claude Code never takes a plugin's version from a repository that merely encloses the install path, and a git-managed `~/.claude` is exactly that case. The value `unknown` appears when neither the plugin's manifest nor its marketplace entry sets `version` and the source type offers nothing to derive one from. Two cases produce it: a plugin with an `npm` source, and a local-directory plugin where neither the plugin directory nor its marketplace is a git repository. Setting `version` in the manifest or in the marketplace entry gives the plugin that version, since both fields are checked before this fallback.